**Q: `create_payment_link` accepts an email address. Can't invoice-chase just use that and let Airwallex deliver the reminder?**

A: The parameter exists, but the skill rules it out. Airwallex's `create_payment_link` tool does take a `shopper_email`, which emails the link from Airwallex. The invoice-chase skill in Anthropic's small-business plugin tells Claude not to use it for reminders, and gives its reason in these words: "the reminder is the owner's message, in the owner's voice, from the owner's mailbox." Reminders for Airwallex invoices instead go out through the owner's mail connector, or come back to the owner as copy.